An application sometimes discovers partway through a session that Claude needs a new system instruction. Editing the top-level `system` field would change the start of the prompt and invalidate the prompt cache for everything after it. On supported models, the Messages API offers another route: add an entry like the one below to `messages` at the spot where the instruction should begin. This is called a mid-conversation system message.

```json
{"role": "system", "content": "Reply in bullet points."}
```